**We run the Anthropic SDK's OpenTelemetry tracing in `metadata_only` mode, so nothing we wrote ourselves reaches the backend, just numbers. Right?**

Not quite. The `metadata_only` content mode, which is the default, omits prompts and responses. Besides identifiers, timing and token counts, it still exports several strings that you chose:

- tool names and tool descriptions
- agent names
- MCP (Model Context Protocol) server names
- your `conversation_id`, which appears as `gen_ai.conversation.id`

Because the conversation ID is exported in this mode, don't put user data in it. The attributes that stay out are `gen_ai.system_instructions`, `gen_ai.input.messages` and `gen_ai.output.messages`, which are added when the content mode is `content`. The SDK's tracing is in beta, and span attributes can change between versions.